Priya maintains a tutoring app written in Java, and she counts the occasions when Claude declines a request, grouped by kind. Her counting code treated a beta message's stop information as always being a refusal, and it needs rework after she upgrades the SDK.

Anthropic Java SDK 3.27.0 (2026-12-22) changed `stopDetails()` on beta messages to return `BetaStopDetails`, a union that holds one of several types. The refusal has to be picked out first, and its category is read from there:

```java
message.stopDetails().flatMap(BetaStopDetails::refusal).flatMap(BetaRefusalStopDetails::category)
```

Here `message` is the beta message, `BetaStopDetails::refusal` selects the refusal variant, and `BetaRefusalStopDetails::category` reads its category. If Priya's app uses a library that was built against an earlier SDK version and reads `stopDetails()` on a beta message, that library must be rebuilt, or it can throw `ClassCastException`.